**Pod name baked into our Idira SWA SPIFFE IDs, and it differs per pod. How do I write a single Claude API rule for that?**

Put a `*` in the rule's `subject_prefix` at the spot where the pod or container name appears. What else the Workload Identity Federation rule needs depends on where Idira Secure Workload Access (SWA) places the name.

When the name is the last part of the ID, the wildcard is enough:

```
spiffe://prod.example.com/k8s-nodegroup/ns/my-namespace/sa/my-service-account/*
```

When the name comes earlier, place the `*` there and also add a `condition` to the rule that checks the rest of the ID.

In both cases, any workload whose SPIFFE ID begins with the prefix gets access to the Claude API. Leave the `/` in front of the `*`, or the example would also match `my-service-account-2`.